An npm install of Claude Code works only after two things have happened: a native binary for the current platform has been downloaded, and a postinstall step has put it in place of the placeholder script that `claude` starts out as. Miss either one and the placeholder remains. The binary arrives as an optional dependency named after its platform, such as `@anthropic-ai/claude-code-darwin-arm64`, and the postinstall step belongs to the package that pulls it in, `@anthropic-ai/claude-code`.